The Claude API's memory tool (`memory_20250818`), which persists an agent's notes in `/memories`, is only as valuable as the agent's judgment about what to write. Comprehensive notes let a later session skip documents that were already studied. Sparse or poorly organized notes have the opposite result: the later session falls back to re-reading the original documents. In the Claude Cookbook context engineering tutorial (March 20, 2026), memory worked well because the first session's notes were comprehensive.